A QA engineer at a food delivery company is setting up a round of hand testing and wants to attach two labels and a related bug ticket. His habit from spreadsheets is to type labels as one line separated by commas, and he asks whether that will do.

It won't meet the requirement. The testdino-manual-runs skill, from the TestDino plugin, states that in create and update payloads for TestDino's manual-run tools, the `tags` and `linkedIssues` fields must be JSON arrays. A JSON array is a list in square brackets, so two labels are two separate entries rather than one comma-separated string:

```json
["checkout", "mobile"]
```

The rule covers both fields, so `linkedIssues` is also an array, even with only one ticket in it. It holds when he creates the run with `create_manual_run` and when he later edits it with `update_manual_run`.